# Starting Simple: The Template Structure in the comps-analysis Skill

A comparable company analysis, or "comps", benchmarks companies against their peers on operating metrics and valuation multiples. The comps-analysis skill in Anthropic's financial-services repository (market-researcher plugin) offers a "Simple Version" template as the place to start, filled in with sample figures for technology companies.

The template has three parts. A title block names the companies, the as-of date and the units. An Operating Metrics block shows revenue for the last twelve months (LTM), year-over-year growth, gross margin, LTM EBITDA (earnings before interest, taxes, depreciation and amortization) and EBITDA margin. A Valuation Multiples block shows market cap, enterprise value (EV), EV/Revenue, EV/EBITDA and the price-to-earnings ratio (P/E). Both metric blocks close with a blank row and then rows for the median, the 75th percentile and the 25th percentile.

Complexity is added only when needed. Quarterly figures join the LTM figures if seasonality matters, and free cash flow (FCF) metrics appear if cash generation is the key story. Industry-specific metrics, such as Rule of 40 for software-as-a-service (SaaS) companies, are another possible addition, and a set of more than 5 companies justifies more statistics rows.

The skill holds that most comps work fine with core metrics alone, so industry additions belong only where they are critical to the analysis. Its optional list covers five sectors. Software/SaaS analyses may add ARR (annual recurring revenue), Net Dollar Retention and Rule of 40; Financial Services may add ROE (return on equity), Net Interest Margin and Efficiency Ratio; E-commerce may add GMV (gross merchandise value), Take Rate and Active Buyers. Healthcare has R&D/Revenue, Pipeline Value and Patent Timeline, while Manufacturing has Asset Turnover, Inventory Turns and Backlog.